**Q: Zoom Video SDK token for Android: who creates it, and how long should it last?**

The server creates it, and it should be short-lived. That guidance comes from the Video SDK Android reference in the partner-built Zoom plugin, in Anthropic's knowledge-work-plugins repository, which lists `VIDEO_SDK_TOKEN` under runtime-only values and says it "should be short-lived and generated server-side."

Two other variables in the reference relate to the token. `ZOOM_VIDEO_SDK_SECRET`, used for token/JWT signing, is required but server only. `VIDEO_SDK_TOKEN_ENDPOINT` is the required URL from which the Android app fetches its token, with a value taken from your backend deployment config.